In a network with a corporate egress proxy, the machine running Claude Code's self-hosted Agent Proxy still needs direct routes, both to the hosts that sessions call and to the Anthropic API. The reason is that three kinds of connection bypass the egress proxy: forwarded traffic (runner and session calls to the Anthropic API among it), OAuth 2.0 token requests, and token requests made with a Google Cloud service account key from a secret reference. For these, the Agent Proxy pays no attention to `HTTPS_PROXY` or `NO_PROXY`.